**Claude Tag connection categories**

Connections in Claude Tag (Claude in Slack) are tools that an admin links for a channel. They fall into six categories, listed here with example tools:

- Knowledge and docs: Google Drive, Notion, Confluence
- Issue tracking: Linear, Jira, Asana
- Data warehouse: BigQuery, Snowflake
- Go-to-market: Salesforce, HubSpot, Gong
- Monitoring: Datadog, Sentry, PagerDuty
- Code: GitHub

Each category adds a different kind of work that Claude can do in the channel.